**Who fetched that list of documents?**

Soo-jin is learning to build Claude integrations at a nonprofit. She wants a file picker in her grant-writing app and is unsure which part of the system should load the file names. She recalls clicking "Add from Google Drive" in Claude's official chat interface and assumes that the model went looking for her files.

That option actually demonstrates resources, the app-controlled primitive of the Model Context Protocol (MCP). When the user clicks "Add from Google Drive", the application fetches a list of the user's documents and displays them in the UI. A person clicked the button, yet the fetching and displaying are app-controlled behavior that serves the interface.

Her picker can follow the same model. Soo-jin exposes the list of grant files as an MCP resource, and her application code fetches it and shows it on screen.